**Running shell commands without a prompt in `claude -p`**

Tasks such as running tests need shell access, and a non-interactive Claude Code run can grant it in advance by including `Bash` among the `--allowedTools` values. The approval covers most shell commands, not all of them. Permission mode matters too: if the session is in auto mode or plan mode, a classifier model can review a command before it runs.

```bash
claude -p "Update the dependency pins and run the tests" --allowedTools "Read,Edit,Bash"
```